**Two jobs that the uninstall commands leave to you**

Running the Kubernetes uninstall commands for self-hosted Claude Managed Agents doesn't settle everything. First, a deployment managed by a tool such as Argo CD needs that tool's automated sync switched off for good, not just paused. Second, disks can survive after the volumes they backed have been deleted, and they stay until someone removes them by hand. That happens when the storage class has its reclaim policy set to `Retain`.